The owner of a landscaping company, Tomás, uploads a file of last year's payments so that Claude can help work out what each subcontractor received. The headers across the top look nothing like a standard export, and he worries that the file is useless.

It can still be used. The tax-season-organizer skill, one of the skills in Anthropic's small-business plugin, lists the columns that Claude looks for in an uploaded CSV, such as `Name` and `Amount` in a PayPal export, and it acknowledges that names vary by export. If the columns don't match the expected names, the skill tells Claude to ask the user to identify the payee name and amount columns.

Tomás therefore answers two things: which column says who was paid, and which says how much. Those are the fields that a total per payee depends on.